**New to Zoom's web Video SDK here. How do I find out who's in the session and whether I'm the host?**

Use the participant methods on `VideoClient`, the singleton client of the Zoom Video SDK for Web. According to the Zoom plugin for Claude, `getAllUser()` returns every participant as a `Participant[]`, and `getCurrentUserInfo()` returns the current user. `getUser(userId)` looks someone up by ID and `getSessionHost()` returns the host; both of these can return `undefined`, so check the result. `getSessionInfo()` returns a `SessionInfo`.

For the current user's role there are three boolean checks: `isHost()`, `isManager()` and `isOriginalHost()`.

```typescript
const everyone = client.getAllUser();
const host = client.getSessionHost(); // may be undefined
const iAmHost = client.isHost();
```